**What's the model lineup for progress updates on Claude Platform on AWS? Same as the Claude API, I'd guess?**

Close, but two models shorter. Progress updates are the notes Claude writes between tool calls, displayed through the Messages API with `thinking.display` set to `"updates"` and the beta `thinking-display-updates-2026-08-18`. Claude Platform on AWS supports them in beta on seven models: Claude Opus 5.6 and Opus 5.5, Claude Sonnet 5.6 and Sonnet 5.5, and Claude Fable 5.2, Fable 5.1 and Fable 5.

The two it leaves out are Claude Mythos 5.2 and Claude Mythos 5.1, both of which the Claude API lists for this feature.